**Where Claude Code explains problems with Enterprise Admin Console settings**

An administrator troubleshooting console-managed Claude Code may need to know why the provider or gateway connection `isn't used`, which JSON settings were ignored, which settings that run commands were accepted from the JSON, or whether **Allow local MCP servers** is turned off. One row of the `/status` output in a developer's `claude` session answers all of these and states the cause of any problem: **Managed settings (remote)**. The row is absent when Claude Code has nothing to report.